**Q: Which connections come from the Claude Desktop on 3P window itself, rather than from the Claude Code engine?**

The app, meaning the Claude Desktop window, makes these connections itself:

- sign-in
- the connection test
- Web Fetch in the Claude tab
- remote managed MCP servers
- sync of the plugin marketplaces you configure

With no proxy-related configuration, this traffic follows the operating system's proxy settings. The distinction matters because the agent (the Claude Code engine that sends inference requests) and the sandboxed shell (where task commands such as `curl` execute) are separate parts, and the three do not all resolve the proxy the same way. The connection test in particular is app traffic, not agent traffic.